Suppose an agent on Claude Opus 5.5 or another supported model makes many tool calls in a row and posts few status notes along the way. That matches how progress updates behave: these short notes for the person watching, displayed through a Messages API beta, become less frequent as a chain of calls gets long. A second factor with the same result is higher effort, which also reduces the number that Claude writes.